Sprint planning is tomorrow, and a developer on a small team has been asked how much work it might be to try another language model in an app that already uses one. She looks for a reference point from a company that has done it.

Jon Noronha, co-founder of the AI-powered presentation platform Gamma, gave one in Anthropic's customer story: "Implementing Claude took a couple days and about ten lines of code." Gamma was already generating presentations with other large language models at the time. It implemented Claude in order to run an A/B test, a comparison of two versions, of Claude 3 Haiku against that existing solution. The story calls the implementation quick and says the results surprised the team. The developer can cite the couple of days and roughly ten lines as Noronha's description of Gamma's experience.